A regular participant in a Zoom Video SDK for Web session cannot start, pause, resume or stop a cloud recording; giving consent is the only recording action open to them. Control belongs to the session's host or manager. This division of roles is listed among the key points of the Video SDK recording guide in the Zoom plugin, a partner-built plugin in the anthropics/knowledge-work-plugins repository on GitHub.